While reviewing a teammate's agent code, Ingrid found a stored session identifier that nothing ever read. The agent rolls back its edits the moment a validation check fails, in the middle of processing messages, and she wondered whether the variable could go.

It can. With file checkpointing in the Claude Agent SDK, capturing the session ID (`message.session_id`) is optional. The value always needed for a rewind is the checkpoint UUID, which is the UUID of a user message that started a turn. An app that calls `rewindFiles()` (TypeScript) immediately, while it is still processing messages, can skip the session ID.

The session ID matters only for rewinding later, after the stream completes, because the app then has to resume that session before it can restore files. If the team adds a "revert yesterday's run" command, the variable comes back.